**Why following the MCP specification is not enough for Claude**

Conforming to the full Model Context Protocol (MCP) specification doesn't tell a developer everything needed to plan a server for Claude. Some specification features aren't supported, the callback URL is specific to Claude, and there are Claude-specific limits on size and on timeouts. These constraints come from Claude's MCP client, which covers only a subset of the specification, so a server's design should be checked against what that client supports.